**Messages streaming compared with Text Completions streaming**

Messages streaming in the Claude API delivers a response that can hold multiple content blocks, and those blocks can be of varying types. That structure makes the Messages format more complex than the Text Completions streaming format. The comparison comes from a reference answer (the expected answer for a test question) in the evaluation of the Claude Cookbook guide on Retrieval Augmented Generation, which was published on July 2, 2024.